**The `refusal` stop reason: a successful HTTP call with a declined request**

The value `"refusal"` in `stop_reason` is how the Claude API reports a refused Messages request. It comes in an HTTP 200 response, so the call itself is not an error. This applies to models such as `claude-opus-5-6`, `claude-sonnet-5-6`, and `claude-haiku-5-5`. Detection belongs on `stop_reason`. The `content`, `stop_details.category`, and `stop_details.explanation` fields are not the signal to test.

In Python, with `message` holding the parsed JSON body:

```python
refused = message["stop_reason"] == "refusal"
```